Drafting the FAQ for a screenplay-feedback tool, a developer reaches an entry left blank: if a Claude API capability that the tool uses has to keep some data in order to function, does that stored material end up teaching future models?

Anthropic makes a commitment on this point for Claude API features that necessarily require storage. Retained data is never used for model training without the customer's express permission. The customer here is the developer's organization, so using a feature that stores data does not by itself make that data available for training.

Related commitments apply to the same features. Anthropic retains only what is technically necessary for the feature to work and purges it on the shortest practical time to live (TTL), the period after which stored data is removed. The FAQ entry should keep the condition "without express permission" in its wording.